**Q: We work with a couple of MCP servers through the Claude API, and I want to log which server each tool call went to. What does the response give me?**

A Claude API beta Messages response (`POST /v1/messages`) represents the use of an MCP tool with a content block of type `mcp_tool_use`. Besides `type`, it has four fields: `id` is a string, `input` is a map, `name` is the name of the MCP tool, and `server_name` is a string holding the server's name. For your log, record `server_name` together with `name`.

```json
{
  "type": "mcp_tool_use",
  "id": "<id>",
  "name": "list_issues",
  "server_name": "tracker",
  "input": {"project": "website"}
}
```

The tool name, server name and input in this example are illustrative values.